**`use_bedrock` and `use_vertex` in Claude Code Action v1.0**

`use_bedrock` and `use_vertex` are the inputs that point Claude Code Action v1.0 at AWS Bedrock and Google Vertex AI respectively. Each is set to `"true"`, and the model is passed separately with `--model` inside `claude_args`, the input for Claude Code CLI arguments. The migration guide's Bedrock example is:

```yaml
- uses: anthropics/claude-code-action@v1
  with:
    use_bedrock: "true"
    claude_args: |
      --model anthropic.claude-4-0-sonnet-20250805-v1:0
```

Its Vertex AI example pairs `use_vertex: "true"` with a differently formatted ID, `--model claude-4-0-sonnet@20250805`.